An IT helpdesk agent can call dozens of internal functions. The developer's workaround is to pick a handful per turn and rebuild the `tools` array each time. Nothing stays cached, because modifying tool definitions on the Claude API invalidates the entire prompt cache: tools, system and messages.

The tool search tool fits this need. It lets the model discover tools on demand. Tools deferred with `defer_loading` are left out of the system-prompt prefix, and a discovered tool's definition is appended inline to the conversation history as a `tool_reference` block. The cached prefix isn't touched, so the cache hit continues across turns.

The developer keeps a small set of always-loaded tools, which are cached, defers the rarely used ones, and lets tool search bring them in as tickets require.